**"Idle" on a self-hosted runner**

Idle is the state a Claude Code self-hosted runner assigns to a session after its turn ends or while its turn waits on its user. There are exceptions, including these:

* The turn has ended and the session isn't waiting on its user, but a background task keeps running.
* The turn waits on an approval that a non-MCP tool requests while that tool runs.
* The turn waits on an MCP server's `elicitation/create` request.

Self-hosted environments are in public beta on Team and Enterprise plans.